# Timeline: one intern's summer in a Claude Console organization

This timeline follows an intern, Lucía, from invite to removal, noting how Claude organization invites and API keys behave at each point. Her team handles membership through the Admin API, which manages members, invites, workspaces, and keys programmatically.

**May 4.** The team sends Lucía an organization invite, five weeks ahead of her start date.

**May 25.** The invite expires unaccepted. Invites last 21 days from when they are issued. Her manager asks for a longer window and learns that the period is fixed, with no setting to change it.

**June 8.** Lucía starts, receives a fresh invite, and accepts it the same day.

**June and July.** Four keys come out of her work, all created in the Claude Console because the Admin API can't create keys:

1. A personal key for experiments.
2. A workspace API key in the team's staging workspace.
3. A key in the Claude Code workspace.
4. A service account key for a reporting job, which acts as a non-human identity (`svac_...`).

**August 21.** The internship ends and Lucía is removed from the organization. Each key's outcome follows its type. The personal key stops working because its user is gone. The staging workspace key keeps working. The service account key keeps working too, since its service account hasn't been archived.

The Claude Code workspace key stops. A teammate expected it to survive like the staging key, but that workspace is the exception: every key in it is bound to the member who created it and ends with that member's removal.

**August 24.** The team reviews the two surviving keys and uses the Admin API to rename them after the jobs they serve.